Risk Assessment and Assumption Analysis (Skill 2) in Anthropic's bio-research plugin lists three mitigations for its example of a bacterial therapy for chronic kidney disease, where the risky assumption is that the key uremic toxins can be determined. The project focuses on the known lead toxins, IS and PCS, rather than discovering new ones. It adds a parallel track that tests multiple toxin candidates. It also designs the study so that learning the toxin's identity is itself the outcome, which gives the project multiple success paths.